**Q: We left the plugin switches off in Claude for Government, but someone on my team still managed to add a plugin marketplace in Claude Desktop. How?**

Check which version of Claude Desktop that person runs. The Config page in Claude for Government has two switches for this, **Let members add plugin marketplaces** and **Let members add their own plugins**, and both default to off. They only take effect on Claude Desktop 1.37937.0 or later, though. On any release before 1.37937.0, members are able to add marketplaces and plugins regardless. If you want the off setting to hold for everyone, make sure all devices are on 1.37937.0 or newer.